Speaking a prompt instead of typing it

Someone who would rather say a request out loud than type it can do so in the Claude mobile apps. The user talks, the speech becomes text, and that text serves as the prompt for Claude. The feature that accepts a spoken prompt in this way is called dictation.